After six months of building a birdsong journal app by herself, a developer wants a script that fetches her Claude token history, and she can't create the administrative key that the script needs. Her Claude Console account is an individual one.

That account type is the obstacle. The legacy Usage and Cost API is part of the Admin API, and an individual Claude Console account can't create an Admin API key. She must first set up an organization, which is done in the Claude Console on the Organization settings page at `platform.claude.com/settings/organization`. With the organization in place, the Admin API can be used with it. Her script is new, so the better target is the Usage and Cost Analytics API (beta), which accepts an Admin API key or another Admin API credential from Claude Console organizations.